While testing an MCP server for a help desk, a support engineer sees that its replies are long data dumps full of opaque codes, and that a failed call comes back with the single word "failed". He asks what the server's output should look like before release.

The Strategic Design part of the quality checklist in the Python guide of Anthropic's mcp-builder skill has three items on this. Response formats should optimize for agent context efficiency. Human-readable identifiers should be used where appropriate. Error messages should guide agents toward correct usage.

The guide's example server illustrates the last two. Its markdown output puts a name in front of the ID:

```python
lines.append(f"## {user['name']} ({user['id']})")
```

For a 404 status it returns "Error: Resource not found. Please check the ID is correct." For a 429 status it returns "Error: Rate limit exceeded. Please wait before making more requests."